A security engineer named Priya already runs internal tooling that pulls records from each of her company's workplace apps. Claude Enterprise is the newest app on her list, and she wants her scripts to fetch its data without anyone copying conversations by hand.

The Compliance API is the Claude Enterprise feature meant for this. It provides programmatic access, so software retrieves the data, and it is intended for data loss prevention (DLP), eDiscovery (finding electronic records for legal matters), and regulatory needs. Conversations, which are retained according to the organization's policy, are exportable through it. The Compliance API also provides activity logging for security monitoring, alongside Claude Enterprise's Audit Logs. Priya would connect her tooling to the Compliance API for both the conversation exports and the activity logging.